**Q: How does Anthropic's product-management plugin rank the requirements in a spec it writes?**

The plugin, published in the `knowledge-work-plugins` repository, has a `write-spec` skill that sorts the requirements of a product requirements document (PRD) into three tiers. Must-Have (P0) requirements make up the minimum viable version, and the feature cannot ship without them. Nice-to-Have (P1) requirements significantly improve the experience, but the core use case works without them, and they often become fast follow-ups after launch. Future Considerations (P2) are explicitly out of scope for v1. They still get written down so that the team designs in a way that supports them, and so that accidental architectural decisions don't make them hard to build later.